Two operations can both be labelled a fix while only one of them is safe. Restoring leading zeros and choosing between two duplicate work orders are such a pair. Because the word "fix" hides that difference, a sweeping approval cannot be trusted to cover things the approver never looked at. This is the practical reasoning that `approval-gates.md` in the Claude for Manufacturing plugin gives for confining a yes to what was visible at the moment it was given.